Priya runs IT for a logistics company. Her team wrote an add-on that enforces house rules inside Claude Code, and she wants it to run first on every laptop while developers' own add-ons stay out.

Her add-on is a mod: a plugin that runs code inside Claude Code. This complete `managed-settings.json` does the job:

```json
{
  "extraKnownMarketplaces": {
    "acme-tools": {
      "source": { "source": "directory", "path": "/opt/acme/claude-plugins" }
    }
  },
  "enabledPlugins": { "acme-guard@acme-tools": true },
  "prependPlugins": ["acme-guard@acme-tools", "sec-default@builtin"],
  "pluginConfigs": {
    "cc-plugin-sec-default@builtin": {
      "options": { "allowManagedModsOnly": true }
    }
  },
  "disableSideloadFlags": true
}
```

The first three keys install `acme-guard` so that it counts as the organization's and run it first, followed by the built-in guard, a policy mod that Claude Code loads ahead of users' mods. `allowManagedModsOnly` makes Claude Code refuse users' own mods, so none of their hooks run. `disableSideloadFlags` rejects `--plugin-dir`, `--plugin-url`, `--agents` and `--mcp-config`. Users' settings hooks, status lines and `/goal` keep working.